A product manager at a marketing software company has shipped three separate AI features and finds that none of them can be chained into a larger workflow. He wonders whether other teams hit the same wall. Mutiny, a startup whose AI agents build branded sales assets, did. It began integrating large language models in 2022, and those early implementations were constrained. The AI could pull styling from a website, generate text variations for different target companies, and conduct basic research. Each of those tasks needed well-defined guardrails, though, and combining them in new ways wasn't possible. Anthropic's case study of Mutiny describes the challenge as isolated AI capabilities with no way to combine them, which Mutiny later addressed by re-architecting around an agent.